To see which words were simplified at each reading level, and which parts of a textbook page found no place in the materials, a teacher can read the brief note delivered with the files. That note comes alongside a slide deck, an exit-ticket worksheet and a separate .docx file for every reading handout, all tied to the standard named in the request. This package is what Claude Cowork produces when Claude Opus 5.5 adapts a page for several levels.